**Q: PayPal says USD 500.00 and my QuickBooks deposit says USD 484.80. Surely that's a reconciliation error I need to chase down?**

Not when the gap is PayPal's fee. The gotchas reference of the month-end-prep skill, in Anthropic's small-business plugin, explains that QuickBooks often records the net bank deposit, after PayPal fees, while PayPal's transaction report shows the gross sale amount. Comparing gross to net will always show a discrepancy equal to the fee. The reference uses these same figures in its example: the USD 15.20 delta between USD 500.00 and USD 484.80 is PayPal's 3.04% processing fee in that case, which it describes as expected and correct rather than an error.